**An existing Slack thread can't use a newly connected AWS role**

After an admin connects an IAM role in Claude Tag, any new thread in a channel where the connection applies gets it without extra action. A thread that was already in progress is handled in two steps. Begin by asking Claude in that thread to use AWS. If it remains unable to, it needs a fresh session loaded with the organization's present configuration, and you trigger that by sending `@Claude !restart` in the same thread.